**Q: We're keen to automate the whole new workflow on day one and turn every policy straight into an enforced rule. That's the recommended approach, isn't it?**

It isn't. For the first real change, Anthropic's article "The path to an AI-native SDLC" advises a more gradual order. Follow the Crawl, Walk, Run progression for the lifecycle stage you picked as your bottleneck. Prompt each step by hand first, then automate the steps that work reliably. Policies get a similar treatment: write a policy as a skill before you enforce it. Hooks suit the strict cases, and the article says to use one for each rule that has no exceptions.